The `mode` that `requestDisplayMode` returns in the MCP Apps SDK describes what Claude did with a view, one rendered instance of an MCP App's UI. If Claude grants a `fullscreen` request, `mode` is `fullscreen`, the view moves, and it then receives host context changes that carry the new `displayMode` and size. If Claude refuses, `mode` is the view's existing mode and the view doesn't move. This TypeScript logs the value, where `app` is the view's `App` instance and `button` is a button in its HTML:

```ts
button.addEventListener("click", async () => {
  const { mode } = await app.requestDisplayMode({ mode: "fullscreen" });
  console.log(`Claude set the display mode to ${mode}`);
});
```